**Recipe: ask Claude about a screenshot saved on disk**

This recipe uses the Claude API's vision support from TypeScript, with the `@anthropic-ai/sdk` package and Claude Opus 5.6. The input is a PNG file named `image.png` in the working directory.

1. **Encode the file.** Read the bytes with `fs.readFileSync` and convert them to a base64 string. In an ES module, pass the bare relative path or derive a directory from `import.meta.url`; `__dirname` is undefined there and throws a `ReferenceError`.
2. **Describe the bytes.** Build a source object with three fields: `type: "base64"`, `media_type: "image/png"` and `data`. The `media_type` field belongs to the base64 form. An image referenced by web address uses a shorter source with just `type: "url"` and `url`.
3. **Assemble the user turn.** Make `content` an array of blocks instead of a string. The pattern places the image block first and the text block with the question second.
4. **Send it.** The ordinary `client.messages.create` call carries the request.

```typescript
import Anthropic from "@anthropic-ai/sdk";
import fs from "fs";

const client = new Anthropic();
const imageData = fs.readFileSync("image.png").toString("base64");

const response = await client.messages.create({
  model: "claude-opus-5-6",
  max_tokens: 16000,
  messages: [
    {
      role: "user",
      content: [
        {
          type: "image",
          source: { type: "base64", media_type: "image/png", data: imageData },
        },
        { type: "text", text: "What's in this image?" },
      ],
    },
  ],
});

for (const block of response.content) {
  if (block.type === "text") console.log(block.text);
}
```

The final loop checks `block.type` because `response.content` is a discriminated union, and TypeScript rejects access to `.text` until the block has been narrowed.